**Q: Finished the monitoring setup. Grafana is empty, Prometheus too. First thing to check for Claude Code?**

Confirm that telemetry is switched on. Anthropic's troubleshooting guide in the anthropics/claude-code-monitoring-guide repository puts this first among its solutions for Claude Code metrics that do not appear in Prometheus or Grafana after setup. The setting is an environment variable, `CLAUDE_CODE_ENABLE_TELEMETRY`, and its value should be 1:

```bash
export CLAUDE_CODE_ENABLE_TELEMETRY=1
```

The guide's later steps follow from there: test with console output, check that the OTLP endpoint (the address of your metrics collector) is accessible, and verify all of the required environment variables.